`validate-readonly-query.sh`, the `PreToolUse` hook script for the Claude Code `db-reader` subagent, scans each Bash command for nine SQL keywords: INSERT, UPDATE, DELETE, DROP, CREATE, ALTER, TRUNCATE, REPLACE and MERGE. Matching ignores case and applies to whole words, and a match blocks the command:

```bash
if echo "$COMMAND" | grep -iE '\b(INSERT|UPDATE|DELETE|DROP|CREATE|ALTER|TRUNCATE|REPLACE|MERGE)\b' > /dev/null; then
  echo "Blocked: Write operations not allowed. Use SELECT queries only." >&2
  exit 2
fi
exit 0
```

A write that uses none of these words is allowed, so connect with a read-only database user.